# Design spaces and variant generation in Claude for Manufacturing

A team designing a part rarely has a single answer. It has a **design space**, which the design-space-explore skill defines as the range of possible designs for a part, bounded on two sides. One boundary is what the engineers are allowed to vary: wall thickness, rib count, hole pattern, material. The other is what the part must satisfy: envelope, mass, load, cost, manufacturability.

The skill's rationale starts from how little of that space gets examined by hand. Modeling one design at a time means evaluating three to five options and picking the best of a small set. The skill answers this by generating many variants at once, inside the CAD tool the engineer already has open.

design-space-explore is one of the skills in the Claude for Manufacturing plugin, published in the anthropics/claude-plugins-official GitHub repository. It works directly in Autodesk Fusion, where it takes an engineer's existing model, applies changed parameters to it and produces a batch of CAD variants. Two limits define the job. The skill never designs from scratch, and it never overwrites the base model. Variants are created as new documents with clear names.

The first limit is deliberate. According to the skill, starting from a model the engineer already has is what makes the output trustworthy and reviewable. Without that constraint, the result would be "a pile of new geometry nobody asked for."